Files that Claude produced while working on one piece of a project end up in the project's folder even after the user clears that work away. Claude Desktop on third-party (3P) makes this copy first, starting with version 20.3155.0. There is an exception: if keeping the files isn't possible, the user gets a notice in advance saying they are removed too. This handling applies when a user deletes a project chat's thread, one of the project's tasks, from the project's page.